**Porting calls from our operator service account to a linked customer's OAuth token. What changes per client?**

In Linked billing (Claude Platform OAuth, beta), the customer's access token takes the place of the operator credential.

- **Anthropic SDK:** pass it as the client's authentication token when building the client. In Python:

```python
client = anthropic.Anthropic(auth_token=customer_access_token)
```

- **`ant` CLI:** set `ANTHROPIC_AUTH_TOKEN` to the token for that command.
- **HTTP:** send it as a bearer token in the `Authorization` header, with no `x-api-key` header.

Wherever the token is in use, unset `ANTHROPIC_API_KEY`. Some clients send that key instead of the token, and Anthropic can then bill you rather than the customer.